When a clinic deadline ends, either the work got done or the deadline is being dropped unfinished, and the legal-clinic plugin in Anthropic's claude-for-legal repository treats those cases differently. Finished work calls for a check with the student that it was really filed or submitted, after which `/deadlines --complete [id]` marks it done. A deadline ended without completion has to carry a written reason in its notes, and that is handled by `/deadlines --close [id]`.